**After Google upgrades the cluster**

On Monday morning, Kenji sees that his team's GKE cluster has moved to a newer version. The cluster hosts self-hosted Claude Managed Agents sandboxes, and his habit has been to wait and see whether any user reports a failing session.

A better habit is to run `preflight` after every cluster upgrade. On GKE, the Agent Sandbox controller that creates the sandbox pods is an add-on, and Google upgrades it together with the cluster. Testing is the safeguard that an operator has there.

The `preflight` check suits the job because it works against the live cluster. It reads the sandbox template as the cluster stores it and dry-run-creates a sandbox, so a changed schema or a changed admission policy fails a check. Kenji adds `preflight` to the team's post-upgrade checklist. The chart `cma-sandboxes` works with the add-on of GKE 1.35, 1.36 and 1.37.